**Q: I assumed all the output fields of my Claude Code `UserPromptExpansion` hook sit at the top level of the JSON, `additionalContext` included. Is that the right shape?**

Not quite. `decision` and `reason` are top-level, while `additionalContext` belongs inside the `hookSpecificOutput` object, next to `hookEventName`:

```json
{
  "decision": "block",
  "reason": "This slash command is not available",
  "hookSpecificOutput": {
    "hookEventName": "UserPromptExpansion",
    "additionalContext": "Additional context for this expansion"
  }
}
```

In this example `"block"` stops the user-typed command from expanding, and the user sees the `reason` text. To let the command proceed and only give Claude extra context alongside the expanded prompt, omit `decision`.